After asking the Claude API for one member of a Workspace, a program gets back an object that represents that member. The call in question is the beta Get Workspace Member endpoint, reached with a GET request to `/v1/organizations/workspaces/{workspace_id}/members/{user_id}`. In the API reference, the returned object's type is named `BetaWorkspaceMember`.